**Holding a plugin at a reviewed version**

Ben, a release manager, lists another team's plugin in his group's catalog. That team commits often, and he wants his colleagues to get the state he tested. His workaround has been to copy the files into his own repository after each review.

His catalog is a Claude Code plugin marketplace, where each entry in `.claude-plugin/marketplace.json` has a `source` telling Claude Code where to fetch the plugin. A git-based source can be pinned to a `ref` or a `sha`, so Ben can point at the other team's repository and pin it there.

Sources that fetch from git include `github` for a plugin that is its own GitHub repository, `git-subdir` for a subdirectory of another repository, and `url` for a git repository on any host. After editing, he runs `claude plugin validate ./my-marketplace` and installs the plugin to test it.